People who keep their work in SharePoint, OneDrive, Outlook, or Teams and want to reach it without leaving Claude can use a single marketplace entry that covers all four services. That entry is the Microsoft 365 plugin, and its page on the Claude marketplace is found at claude.com/marketplace/plugins/microsoft-365.